**Q: Could someone show me a complete example of the metadata file that an MCP client hosts for URL-based registration?**

SEP-991, a Model Context Protocol (MCP) proposal created 2025-07-07, gives this example Client ID Metadata Document, the JSON file served at the HTTPS URL that the client uses as its ID:

```json
{
  "client_id": "https://app.example.com/oauth/client-metadata.json",
  "client_name": "Example MCP Client",
  "client_uri": "https://app.example.com",
  "logo_uri": "https://app.example.com/logo.png",
  "redirect_uris": [
    "http://127.0.0.1:3000/callback",
    "http://localhost:3000/callback"
  ],
  "grant_types": ["authorization_code"],
  "response_types": ["code"],
  "token_endpoint_auth_method": "none"
}
```

The required minimum is `client_id`, `client_name`, `redirect_uris` and `token_endpoint_auth_method`; the example adds `client_uri`, `logo_uri`, `grant_types` and `response_types`. The `client_id` must match the document's URL exactly, and "none" is the value for public clients. SEP-991 is Final and kept as a historical record, so confirm details against the current MCP specification.